A department's digital services director is rolling out an AI assistant to five offices under her. She would like each office to begin from a common starting setup instead of deciding everything from scratch.

Layered configuration in Claude for Government is the feature for this. It sets defaults for sub-agencies, and Anthropic's July 7, 2026 announcement lists three things those defaults include: what Claude can connect to, which features are available, and instructions that guide how Claude interacts with users. She can use it to establish default connections, default features and default instructions for the offices. It sits alongside other administrative tools in the product, such as allocating seats and prepaid usage to sub-agencies. These capabilities arrived with the public beta of Claude Code and Claude Cowork in Claude for Government Desktop.